# Worked Example: From One Question to a Small Project in Claude

Dana has just moved and opens claude.ai to get help with a bare wall. Her session follows Anthropic's four tips for new users: start simple, be specific, iterate, and explore.

**She starts simple.** Dana types a prompt, meaning a message to Claude, into the chat interface and clicks the submit button: "How do I hang a picture frame in my room?" She phrases it as she would for a friend or coworker, since natural, conversational wording is the best approach with Claude.

**She gets specific.** A more specific request lets Claude assist better, so she adds: "The wall is plaster, and the frame is heavy."

**She iterates.** After reading the reply, she sends a follow-up question: "What changes if I hang three frames in a row?"

**She explores.** Prompts can also be complex requests such as multi-step projects, analysis, creative writing, coding, or technical tasks. Dana treats Claude as a collaboration partner and asks it to plan the whole room's decoration in stages. For this larger job she reviews two choices that the Claude apps give her: how much effort Claude puts into each response, and whether it uses extended thinking. She also types "/" to view additional options and commands, which clicking the "+" button in the lower left would show as well.

Should she reach her usage limit, or send a prompt that exceeds the available context window (the amount of text Claude can take in at once), Claude will notify her.